Lucía, a release manager at a publishing company, has an automated step in which Claude works on her repository. The later steps need to know whether that work went through and where the record of it is kept.

The Claude Code Base Action, which runs Claude Code within GitHub Actions workflows, reports back through four outputs:

- `conclusion` is the execution status of Claude Code, either 'success' or 'failure'.
- `execution_file` is the path to the JSON file containing the Claude Code execution log.
- `structured_output` is a JSON string of structured output fields, given when `--json-schema` is provided in `claude_args`, the input for extra CLI arguments.
- `session_id` is the Claude Code session ID, usable with `--resume`.

Lucía's two questions map to the first two. She checks `conclusion` for the status and follows `execution_file` to the log.